Three subcategories in Anthropic's example intent list for Claude ticket routing mention compatibility, each under a different parent category:

- Compatibility issue, under technical issue
- Product compatibility questions, under product information
- Third-party compatibility inquiries, under integration and API

The parent categories are user intents, meaning labels for what the customer wants from the support ticket.